For Claude to have its tools in the very first session of a newly approved Slack channel, the channel's access has to be in place promptly. With the beta Claude Tag API for Claude Enterprise organizations, the order is to turn Claude on in the channel and, immediately afterward, attach every named set of access that the channel requires. Each such set is called a Bundle.